`retry-after` gives the wait, in seconds, before you resend a Claude Tag API request that returned `429`. Pause for that many seconds, then send the request again. The `429` has one of two causes: your organization is over one of the Claude Tag API rate limits, or Slack limited the channel lookup performed by a setup request. The API is in beta and available to Claude Enterprise organizations only.